**Q: We turned on Resumable Messages in the Claude API. Does that change what a refused response looks like or how we retry?**

It changes both. A refusal is a response that a safety classifier ended, with `stop_reason` set to `refusal`. With Resumable Messages on, the block that was interrupted is left out of `content`, so don't expect to find the unfinished piece there.

The refusal can also return a token that lets you resume on another model. That token replaces the fallback credit token, the one a self-written retry otherwise uses to redeem fallback credit and avoid paying for a second cache write. Update retry code that expects the credit token, and since the resume token can be returned but isn't promised, handle its absence too.